The hillclimb analyzer is the step that examines an eval's train cases and produces fixes during iterative improvement of a Claude API application. What it fixes depends on what it is shown. Given a train slice hand-picked from the worst-scoring cases, it only ever sees pathological examples, so its fixes target the tail of the case set rather than the overall population. A randomly drawn train slice avoids this, and the analyzer can still focus on the failures inside it.